Parallel tool use on the Claude API means that Claude can make several tool calls within a single response. The application's side matters too: tool results have to follow certain formatting rules for parallel calls to keep working. The behavior is optional, because a developer is able to disable parallel tool calls.